**Building `ant` from source: prerequisites, command, and where does the binary land?**

You need Go 1.26.11 or later. With that toolchain in place, `go install` builds `ant`, the Claude API command-line tool, from source:

```bash
go install github.com/anthropics/anthropic-cli/v2/cmd/ant@latest
```

Note the `v2` segment in the module path. The binary is placed in `$(go env GOPATH)/bin`. When that directory isn't already part of your `PATH`, append it:

```bash
export PATH="$PATH:$(go env GOPATH)/bin"
```

Skip the export if the directory is already there. A final `ant --version` checks that the installation worked and that your shell can locate the command.